**PreModelSwitch decision control in Claude Code**

A PreModelSwitch hook runs before Claude Code (v2.1.251 or later) applies a model switch that the user or a client requested, and it has three possible outcomes: cancel the switch, ask the user to confirm it, or let it proceed. There are two simple ways to cancel. The hook can exit with code 2, or it can return JSON whose top level has `decision` set to `"block"`:

```json
{
  "decision": "block"
}
```